# Code review: SDK pin is too old for the tools in this change

The change adds tool features to a Go agent built on the Anthropic Go SDK (anthropic-sdk-go) but leaves the dependency pinned:

```
require github.com/anthropics/anthropic-sdk-go v1.51.0
```

**Comment 1, no action.** The pin covers code execution: `code_execution_20260120` was added in exactly this release, 1.51.0, on 2026-06-18. The MCP (Model Context Protocol) tool helpers are covered too, since they date from 1.41.0 (2026-05-06).

**Comment 2, blocking.** The description mentions the 20260318 web fetch tool. Support for it came in 1.53.0 (2026-06-29), two feature releases after the pin.

**Comment 3, blocking.** MCP Tunnels are a separate addition from the MCP tool helpers. The Go SDK began supporting them in 1.58.0 on 2026-07-16.

**Comment 4, blocking.** Changing tools during a conversation involves two releases. Tool addition and removal blocks and `tool_change` events shipped in 1.61.0 (2026-07-24), the release that also added `claude-opus-5`. The `mid-conversation-tool-changes-2026-07-01` beta was added in 1.62.0 (2026-08-06). Please mark it as a beta in the description. The same 1.62.0 release also listed support for the advisor tool, session budgets, pinned inference location and skills auto-loading from GitHub.

**Comment 5, blocking.** The computer use and browser use toolsets need 1.65.0 (2026-08-19), which also took the Files and Skills APIs to general availability. The Managed Agents web search config in the follow-up ticket needs 1.66.0, published that same day with self-hosted sandbox memory.

**Requested change.** Move to 1.66.0, which covers this work and the follow-up:

```
require github.com/anthropics/anthropic-sdk-go v1.66.0
```